A guard that aborts on every ending other than `tool_use` is too strict for `client.beta.messages.toolRunner`, the beta tool runner in the Claude TypeScript SDK, when streaming. It would halt a tool-carrying turn that was only paused, even though on `@anthropic-ai/sdk` 0.121.0 and later the runner continues such a turn on its own. The condition therefore needs a second exemption, for the `stop_reason` value `pause_turn`.

```typescript
const message = await messageStream.finalMessage();
const hasToolUse = message.content.some((b) => b.type === "tool_use");
const mayContinue =
  message.stop_reason === "tool_use" || message.stop_reason === "pause_turn";
if (hasToolUse && !mayContinue) break;
```